**`recurrence.weekly_days`**

`weekly_days` is a field of the `recurrence` object for a weekly recurring meeting in the Zoom REST API. Its value is a string of day numbers separated by commas, with numbering that begins at Sunday: 1 is Sunday, 2 is Monday, and the rest follow in order. The string `'2,4'` therefore selects Monday and Wednesday, as in this weekly example from the Meeting Automation guide of the partner-built Zoom plugin for Claude:

```javascript
recurrence: {
  type: 2,  // Weekly
  repeat_interval: 1,
  weekly_days: '2,4',  // Monday, Wednesday (1=Sun, 2=Mon, etc.)
  end_date_time: '2024-12-31T00:00:00Z'
}
```